**Troubleshooting: a `claude -p` call was refused, but no safety event exists**

*Applies to:* Claude Code v2.1.307 through v2.1.311 sessions that still export `claude_code.safety_event` over OpenTelemetry. Version 2.1.312 and later never send this event. Sessions on the older versions stop at their next feature-flag refresh unless they don't fetch flags, as on Amazon Bedrock, Google Cloud's Agent Platform, or Microsoft Foundry.

*Symptom:* A `-p` run didn't make an edit, yet no safety event mentions the call.

*Likely cause:* The call needed a prompt with no category. That term means no safety event `category` value names the check behind the prompt; the `default` mode prompt for an edit inside the working directory is an example. If the run used neither `--permission-prompt-tool` nor `--permission-prompts none`, nobody could answer, and the refusal left no safety event.

*Confirm it:* Look for a `tool_decision` event reporting `"reject"` with `source` `"config"`, then verify that no safety event shares its `tool_use_id`.

*Compare:* With `--permission-prompts none`, the session can't show prompts, and an uncategorized prompt is recorded under the category `"permission_mode"`. That category also covers `dontAsk` and plan mode, and its details are in `reason_code` and `reason_type`.

*Other gaps that are expected:* Check `tool_decision` for these calls too, since they have no safety event of their own:

- a call approved at a prompt with no category
- a call that a `canUseTool` callback or `--permission-prompt-tool` tool approved at a prompt that only a `PreToolUse` hook required
- an `AskUserQuestion` or `ExitPlanMode` call, whether declined or not

Such calls can still be followed by `"sandbox_network"`, `"sandbox_other"`, or `"hook_review"` events, which are sent after the call runs.